**`pdftoppm` options in the example DOCX skill**

`pdftoppm` is the tool that the example DOCX skill in Anthropic's November 19, 2025 article "How to create Skills" uses to convert PDF pages into images.

```bash
pdftoppm -jpeg -r 150 document.pdf page
```

In this command, `-r 150` sets the resolution to 150 DPI, a value that can be adjusted to balance quality against size. The `-jpeg` flag selects JPEG output, and `-png` can replace it when PNG is preferred. The final argument, here `page`, is the prefix for the output files.